**I assumed the Pinterest part of Social Ads by OG only manages ads and has nothing for researching what people search for. Is that so?**

That assumption is mistaken. The `pinterest-ads` component of the Social Ads by OG plugin for Claude lists search trends and keyword volumes among the things it covers. Ad management is there too: the marketplace listing names Pinterest ad accounts, campaigns, ad groups, ads and shopping ads along with their review status. It also mentions two kinds of reports, on performance and on targeting.